Say a team wants one project's Claude API keys grouped together, its usage tracked separately, a custom spend or rate limit placed on it, and access to it governed by user roles. Anthropic's Developer Console gained a single feature covering those four needs on September 10, 2024. That feature was named Workspaces.